Some tool results in a long search task are surprising and deserve reflection before the next call, while others are not. The Claude Messages API has a setting that leaves this choice to Claude, allowing it to reason after an unexpected result and move on without thinking after an ordinary one. The Claude Cookbook's Python agentic search loop enables it for `claude-sonnet-5-5` by giving the `thinking` parameter the type `adaptive`, known as adaptive thinking.

```python
request = {
    "model": "claude-sonnet-5-5",
    "thinking": {"type": "adaptive"},
    # other request fields
}
```